For some AWS accounts, there's no need to ask anyone whether Anthropic will be blocked from assuming your storage roles: it will be. These are accounts opened via **Sign up for AWS (new)**, which sit in an organization whose policies AWS manages. Customer-owned storage for Enterprise Frontier Safeguards (beta) therefore requires a policy exception there, and AWS's page "Managed policies for your organization" is the one to read before you edit anything. The blocking rule is the `DenyAnyoneOutsideMyOrgAndAWS` statement inside the resource control policy `ManagedAccountResourceControlPolicy`.